When an existing member of a Claude Team or Enterprise organization sends someone an invitation, it is subject to the same approval mode as a join request made through organization discovery, the feature for finding a company's organization at sign-up. An admin who changes the mode therefore affects both routes into the organization. The mode is either "Approve automatically" or "Require admin approval," and admins pick it in the setting labeled New member approval.